Short on time before a demo, Aisha considers skipping the server for her book club's iPhone meeting app. She could paste the confidential credential straight into the project and let the app handle everything on the phone.

The Zoom plugin for Claude rules this shortcut out. Among the guardrails of the iOS Join/Start Pattern in its Meeting SDK skill (anthropics/knowledge-work-plugins repository) is the line "Do not put SDK secret in iOS app bundle."

Both flows in the pattern have the app obtain its signature from the backend. To join as an attendee, the app requests a short-lived signature from the backend before initializing and authenticating the SDK. To start as a host, it receives a role-aware signature from the backend, together with the host's `ZAK`. Aisha needs a backend that supplies signatures, even for the demo.